The `content` field of a `role: "system"` entry in `messages` holds either a plain string or content blocks in the Claude Messages API, on supported models such as Claude Opus 5.6. The block form looks like this:

```json
{"role": "system", "content": [{"type": "text", "text": "Write all SQL as parameterized queries."}]}
```

A system message with `text`, `tool_addition`, or `tool_removal` blocks carries content (the two tool-change block types are in beta). Strict placement then applies: directly after a `user` turn or an `assistant` turn ending in a server tool result, and either last in `messages` or directly before an `assistant` turn.